**Released at the limit, then resumed**

A user of a Claude Code self-hosted environment (Team and Enterprise public beta) may send a message and find the session back on a fresh clone, with unpushed work gone. One cause is a release at the runaway-session limit. Runners on v2.1.260 or later release a session that is waiting on its user, give leftover background tasks up to 60 seconds once the turn has ended, and hold off on a running turn until it finishes or next waits on its user. These rules govern the grace window that follows the `--kill-session-after-min` limit.